**Archive a Vault on Claude Platform on AWS**

On Claude Platform on AWS, the beta Archive a Vault endpoint is served from the regional host `aws-external-anthropic.$AWS_REGION.api.aws`. It archives a vault, which stores credentials for use by agents during sessions. The curl example signs the POST with `--aws-sigv4` and `--user`, and adds the session token, workspace ID, version and beta headers.

```bash
curl https://aws-external-anthropic.$AWS_REGION.api.aws/v1/vaults/$VAULT_ID/archive \
    -X POST \
    -H 'anthropic-version: 2026-10-21' \
    -H 'anthropic-beta: managed-agents-2026-04-01' \
    --aws-sigv4 "aws:amz:$AWS_REGION:aws-external-anthropic" \
    --user "$AWS_ACCESS_KEY_ID:$AWS_SECRET_ACCESS_KEY" \
    -H "x-amz-security-token: $AWS_SESSION_TOKEN" \
    -H "anthropic-workspace-id: $ANTHROPIC_AWS_WORKSPACE_ID"
```